An attorney reading a reviewed privilege log can see the origin of each cited rule or authority from a bracketed tag. `[user provided]` marks what the reviewing attorney supplied, `[model knowledge — verify]` marks a citation recalled from training data, and `[web search — verify]` marks a web result. Material from a legal research connector shows `[Westlaw]`, `[CourtListener]`, `[Trellis]`, `[Descrybe]` or the MCP tool's name. Applying these tags to every reference is what the privilege-log-review skill, in the litigation-legal plugin of Anthropic's claude-for-legal repository, instructs Claude to do.